Two administrators at a software company on Claude Enterprise both offered to troubleshoot an analyst's personal plugin. Jun, one of them, wants to know whether the other already fetched its files before doing the same work twice.

The Compliance API activity feed may show it. When a key downloads an archive from a member's personal marketplace through the Download Plugin Version Archive endpoint of Anthropic's Plugins API, the feed can record a `claude_plugin_archive_accessed` event. That event identifies the key, the plugin, the version and the member.

Jun should not read an absent event as proof that nobody downloaded the files. Recording happens only while activity events are captured for the plugin's organization, and even then a record is not guaranteed. The endpoint serves the files whether or not the download gets recorded.